# Finding where an MCP Inspector OAuth flow goes wrong

When authorization against an MCP server fails and the failing step is unclear, you can have the flow traced live on stderr. The trace shows which metadata URLs were fetched and with what status, what was sent and returned for client registration, the authorization URL, and both sides of the token request. Sensitive values (client secrets, verifiers, codes and tokens) appear redacted, and `--quiet` does not suppress the trace. Both the MCP Inspector CLI and `mcpdo connect` produce it when you add `--oauth-debug`.

```bash
mcpdo connect --oauth-debug
```